# Troubleshooting: Get Agent on Claude Platform on AWS

**Situation.** You moved a working Get Agent call from the Claude API to Claude Platform on AWS and it no longer returns your agent. Get Agent is the beta Managed Agents endpoint that retrieves one agent by ID through `GET /v1/agents/{agent_id}`. Compare your request with the AWS form:

```bash
curl https://aws-external-anthropic.$AWS_REGION.api.aws/v1/agents/$AGENT_ID \
    -H 'anthropic-version: 2026-10-21' \
    -H 'anthropic-beta: managed-agents-2026-04-01' \
    --aws-sigv4 "aws:amz:$AWS_REGION:aws-external-anthropic" \
    --user "$AWS_ACCESS_KEY_ID:$AWS_SECRET_ACCESS_KEY" \
    -H "x-amz-security-token: $AWS_SESSION_TOKEN" \
    -H "anthropic-workspace-id: $ANTHROPIC_AWS_WORKSPACE_ID"
```

**Check the host.** The AWS address is `aws-external-anthropic.$AWS_REGION.api.aws`, not `api.anthropic.com`. The region variable appears twice, once in the host and once in the signing string.

**Check the authentication.** This call uses SigV4, the AWS request-signing scheme, in place of a bearer API key. curl signs through `--aws-sigv4`, takes the access key ID and secret access key through `--user`, joined by a colon, and sends the session token in `x-amz-security-token`.

**Check the workspace header.** Get Agent lists three optional headers: `anthropic-version` and `anthropic-workspace-id`, both strings, and `anthropic-beta`, an array of AnthropicBeta values. The Claude API example omits `anthropic-workspace-id`, so a copied request probably lacks it. The AWS example sets it from `ANTHROPIC_AWS_WORKSPACE_ID`.

**Check what should not have changed.** The path still ends in `/v1/agents/$AGENT_ID`. The values `anthropic-version: 2026-10-21` and `anthropic-beta: managed-agents-2026-04-01` are identical in the Claude API, Claude Platform on AWS and Google Cloud (Anthropic managed) examples, so keep both headers when you port the call.